**Q: what goes in `{id}` for the claude tag slack channel GET?**

The channel's identifier, passed as a string. For the Claude API's beta Get Slack Channel endpoint, which fetches one Slack channel set up for Claude Tag, the `id` path parameter always starts with `slch_`. It is the only path parameter:

```
GET /v1/organizations/claude_tag/slack_channels/{id}
```

The prefix gives you a quick check before sending a request. If the value your script is about to insert doesn't begin with `slch_`, it isn't the identifier this endpoint describes, and you should look for where the wrong value came from.